**Decision guide: does openshell-policy fit your deployment as it stands?**

The openshell-policy reference in anthropics/claude-quickstarts holds Claude Managed Agents sessions in NVIDIA OpenShell sandboxes to a signed ceiling on network access. Check your plan against these conditions.

**If you need more than one sandbox host,** extra work is required. The ledger, the stops, the evidence and the starting grants live as files on one machine, and a second host has its own set. A stop on one does not reach the other, and shrink, which trims unused grants, would remove a rule used only on the other host. The shared store that a fleet needs for those four is not built.

**If each service must have its own account,** the design conflicts. The dispatcher, reviewer, audit collector, `stop` and `resume` all write `state/`, so they run as the same account.

**If your host rotates log files,** exclude `state/ledger.jsonl`. Stops, breaker counts, decided proposals and the list of sandboxes agentpolicy made are read from it. Rotating, truncating or moving it cancels any stop in the lost part and causes each sandbox without a record to be replaced, `/workspace` included, at its next work item. Back it up and ship copies instead.

**If you run many sessions,** schedule deletion of old sandboxes. Finished sessions keep theirs because `/workspace` lets them continue, the collector holds a stream for each existing sandbox, and the gateway allows 1,024 per connection.

**If you want persistent askers halted automatically,** run the reviewer. Its `breaker` in `agentpolicy.yaml` stops a session at `max_rejections` rejected proposals since the last resume (default 3), or at the first decision whose code is in `stop_on` (default `suspicious`, from the Claude reviewer). When proposals are off, each one is rejected, so the third stops the agent.